A long gap between a subagent's custom tool call and your client's handling of it can come from waiting on the wrong signal. In a Claude Managed Agents (beta) multiagent session, any thread that is still `running` keeps the whole session from going `idle`, so `session.status_idle` can lag far behind the call. No wait is required. The server copies the call to the primary thread (the session-level stream), and the moment to act is the arrival of that `agent.custom_tool_use` event.